**The agent type on Bedrock says `execution_identity` may be null. Does that mean I can create an agent without giving it a role?**

You can't. In a returned Managed Agents agent object on Amazon Bedrock (beta), `execution_identity` is null in a single case: the agent was stored with no role. No request is able to create an agent like that.

On Create Agent (`POST /anthropic/v1/agents`) the field is required. When the request names no role, or names an empty one, Amazon Bedrock refuses it with a 400 error. An agent that you create through the API therefore has a role, returned as an object with `"type": "aws_role"` and a `role_arn` holding the IAM role's ARN. That role is the one a session can take when its create-session request names none.